Priya maintains a client library for a logistics company and is writing type definitions by hand. She has reached the block that represents output from running shell commands, and she wants to know how many fields it has and whether its parameter counterpart looks any different.

In the Claude platform's beta Messages API, the two types are `BetaBashCodeExecutionOutputBlock` and `BetaBashCodeExecutionOutputBlockParam`. Both carry exactly two fields, and the fields are the same:

```
type: "bash_code_execution_output"
file_id: string
```

The `type` field is the fixed string `"bash_code_execution_output"`, and `file_id` is a string. On `BetaBashCodeExecutionOutputBlock`, `type` is also listed with the default `bash_code_execution_output`. Priya can therefore define both types with an identical pair of fields, keeping the two names separate so that they match the API reference.